**Q: How does Claude for Manufacturing notice if stray bodies or sketches turn up in the copy it's modifying?**

The procedure in `adapt-prior-model.md` runs two integrity checks on the new document. Before any change, its bodies and sketches must match the prior model's list name for name; a copy is not empty, so the test is that it lists exactly what the prior model held. After the changes, it must hold the same names plus only what the step created.

Anything else counts as foreign geometry. In the first check, that means the add-in is replaying an earlier script, so Claude is told to stop and ask the user to restart Fusion. In the second check, the step fails with both lists recorded.